Before leaving for lunch, the maintainer of a ski-rental booking assistant saves the settings that should send Claude API traces to his monitoring dashboard. No customer traffic is due until evening, and he wants proof now that the connection works.

The Claude Console has a built-in check. What he saved is an OpenTelemetry destination: an observability platform's OTLP endpoint plus the way to authenticate with it. Saving it opens the destination's page, where **Send test** sends a test span named `anthropic.test`.

The Console answers with a message, which says either that the destination received the test span or how the delivery failed. One step remains after a success message: he opens his observability platform and confirms that the `anthropic.test` span arrived there.